**I'm new to this. If a below-level worksheet has a set of sentence helpers at the top, how is Claude supposed to introduce them without making kids feel singled out?**

The `k12-lesson-differentiation` skill, from Anthropic's `anthropics/k12-teacher-skills` repository, gives the wording. Sentence supports placed at the top of a below-tier document are introduced universally, with the line "You can use these sentence supports:". The skill contrasts this with "Use these if you get stuck," which Claude should not use. The first line offers the supports to anyone holding the page, while the second ties them to being stuck. Below-tier documents are the versions for students below proficiency level, and the skill's asset-framing rule says their student-facing language must not signal reduced expectations.